**A parcel tracker's two tool surprises**

Adding a reasoning allowance to a parcel-tracking assistant on Claude Haiku 4.5 produced two bug reports. Requests that require Claude to call the tracking lookup now return an error. After that requirement was removed, Claude reasoned at the start of its turn but showed no reasoning between the first lookup and the second.

The allowance is extended thinking, set on the Messages API as `thinking={"type": "enabled", "budget_tokens": 4000}` in Python, and it carries two tool-use rules. A forced tool call is not allowed alongside it and returns an error, so each request has to drop either the forcing or the budget. Thinking between tool calls requires a beta and doesn't occur without it.

Extended thinking is deprecated in favor of adaptive thinking, and Claude 4.7 and later models reject it with a 400 error.